**Attributing Claude Enterprise usage and cost to people after an upgrade**

A job that groups per-user usage or cost rows by email address finds nothing at `actor.email` once it calls the Claude Enterprise Analytics API with version `2026-10-21`. Likewise, a loop over `summaries` in the activity summaries response has no field to read. The old names were dropped from responses. The email now lives in `actor.email_address`, and the activity summaries are listed under `data`.